Aiko built a Claude Code plugin that gives Claude a new ticket lookup tool, and she named the plugin after her company's ticket system. Adding the tool fails with an error.

Her code is a mod, and it adds the tool with `$.tool.register`. The error that call throws contains `would be named as a tool of one of the organization's servers`, a message from Claude Code's built-in guard. One cause is a plugin name that matches one of the organization's MCP server names or plugin names.

Aiko should rename the plugin, then update any hooks that match on the tool's old full name. A name clash is only one cause, though. If the error remains after the rename, she should ask an administrator whether `managed-mcp.json` is readable and valid.